Worst-case aggregation, like fail-on-any, suits a Claude Platform eval that asks about rare high-stakes behaviours such as data deletion or irreversible actions. Aggregation here means how case scores are combined into a result. A mean is diluted by easy cases, so it reflects these behaviours less well. For a question about typical-case quality, the mean remains the right choice.